**Requests succeed, but the activity feed is missing content on Claude Opus 5.6**

Missing narration after a model switch can have no error behind it. On Claude Sonnet 5 and Claude Opus 5, 4.8, 4.7, 4.6, 4.5 and 4.1, everything written between tool calls arrives as `text` blocks. Sonnet 5.5's `between_tools` mode summarizes each progress update, and Opus 4.6, 4.5 and 4.1 with thinking on also supply reasoning summaries by default. Claude Opus 5.6 returns empty `thinking` blocks by default, so that content might disappear from view. To get summaries, set the `display` field of `thinking` to `"updates"` (beta) or `"summarized"`.